`SubscriptionsListenResult` is the result of a `subscriptions/listen` request in Model Context Protocol (MCP) version 2026-07-28, and it signals that the subscription has ended gracefully. The listen stream is long-lived, so the server sends this result only when it tears the subscription down, for example during server shutdown. If the transport closes abruptly, the client gets no response.